**Q: I sent the wrong redirect URI in my Claude Linked billing code exchange and got `invalid_grant`. I fixed the typo. Why can't I just retry with the same code?**

The failed attempt spent it. In Linked billing (Claude Platform OAuth, beta), an exchange with a wrong redirect URI or a wrong PKCE code verifier uses up the authorization code, and the customer must approve again.

`invalid_grant` has four possible causes: the redirect URI was wrong, the verifier was wrong, the code expired (it lasts 5 minutes), or the code had already been used. The redirect URI to send is the one from your pushed authorization request.

A timeout is handled differently. If the exchange request timed out, send the same code once more.